# Questions from new Max and Ultra subscribers about monthly API credits

Claude's Max and Ultra plans include monthly credits for the Claude Platform, claimed by linking a Claude Console organization to the plan.

**How much do I get?**
Max includes $100 a month and Ultra includes $200 a month.

**I subscribed two days ago. Can I claim now?**
Not yet. New subscribers become able to claim after seven days on an eligible plan. The subscription also has to be active and in good standing.

**I bought my subscription on my phone. Am I excluded?**
You are still eligible. It makes no difference whether you subscribed on iOS, Android, or the web. The claim does have to be made on claude.ai in a web browser.

**Do I have to enter a credit card in the Claude Platform first?**
No card is required on Claude Platform, either for claiming the credit or for using it.

**Which email should I use for the Claude Console?**
The recommended choice is the same address that you sign in with on claude.ai.

**The linking flow gave me an error. What now?**
Leave it for a few hours and then try again.

**Where can I see what I have left and when it expires?**
The Claude Console's **Billing** page, at platform.claude.com/spending/billing, lists all credits, the monthly ones included. Each entry shows an amount and an expiry date.